**Q: A teammate pasted me a Claude snippet for C# with the top of the file cut off. It mentions `AnthropicClient`, and I have no idea what to import. Help?**

Add this line:

```csharp
using Anthropic;
```

`AnthropicClient` is the client class of the official Anthropic SDK for C#, and it is in the root `Anthropic` namespace together with the SDK's top-level options. That one directive brings in both.

The snippet may need further imports, because the SDK spreads its other types across namespaces. If it builds requests for `client.Messages.*`, types such as `MessageCreateParams` and `Model` come from `Anthropic.Models.Messages`. If it calls `client.Beta.Messages.*`, the request types come from `Anthropic.Models.Beta.Messages` instead.